Sometimes a change has no cache-preserving form on the chosen Claude model, and the only thing left to decide is when to send it. Sending it while the full history still travels with the request means rewriting all of that history, which is also true of the request that sets off a compaction. Waiting one request longer costs the least. System prompt or `tools` edits remain exposed to a 400 error at that point on models that run the prefix check. This kind of moment, right after compaction, is called a natural break.